**`set_permission_mode` validation**

`set_permission_mode` became stricter in version 0.3.214 of the Claude Agent SDK for TypeScript. It began rejecting unrecognized permission modes with an error, where it had silently adopted them before. The same release made the `'manual'` alias accepted at every ingress. That alias had been introduced in version 0.3.200 as another name for the `'default'` permission mode in SDK inputs.